# Runbook: Clearing Out a Finished Claude Managed Agents Experiment

Use this runbook after a round of trial runs on Claude Managed Agents (beta), when old sessions and test uploads are no longer useful. A session is a running agent instance that performs a task inside an environment.

**Step 1: Plan on deleting things yourself.** A session's transcript stays until you delete it. The API lets you remove a session at any time, so the timing is yours to choose.

**Step 2: Set the header if you script raw HTTP.** Calls made through the SDK or the `ant` CLI already carry the beta header. A script that builds its own requests to Managed Agents endpoints adds this line:

```
anthropic-beta: managed-agents-2026-04-01
```

When the documentation page for the particular feature you are calling asks for a different header setup, use what that page says.

**Step 3: Delete the sessions.** Work through the sessions the experiment created and remove each one you have finished with.

**Step 4: Delete the uploaded files.** File deletion is its own API operation, apart from session deletion. Anything you uploaded needs a separate delete, which is likewise available at any time.

**Background on retention status.** The Managed Agents data handling rules apply to three endpoints:

- `/v1/agents`
- `/v1/sessions`
- `/v1/environments`

None of them is eligible for HIPAA, and that status extends to all Managed Agents sub-features. They are also not eligible for Zero Data Retention (ZDR), with one exception: self-hosted Managed Agents under Legacy ZDR.